Anyone looking for one helpdesk vendor's published figures on how AI models perform in customer support, and what they cost, can consult two public pages. A customer support benchmark sits at https://www.richpanel.com/leaderboards/support-benchmark, and an AI model leaderboard for customer support sits at https://www.richpanel.com/leaderboards/models. Both pages belong to Richpanel, which points to them from its listing in the Claude marketplace.